**Filtering stray lines when extracting fields with Claude citations**

An answer from the Claude API with citations enabled may include lines that are not data, such as a closing note, even though the prompt asked for one line per field. Two filters remove them: drop any line lacking a colon, and drop any line whose name is missing from the requested fields. Between those filters, divide the line at the first colon only and strip surrounding spaces from both halves. What remains are the "field: value" pairs, such as `sky_color` with `blue`.